**I always append Claude's final response to my message list, no conditions. A colleague says that can break the next request in our Python MCP client. How?**

Your colleague is right. Anthropic's Messages API rejects an empty assistant message, so storing a reply with no content puts a message in the history that the API won't accept. The Python "Build an MCP client" tutorial guards against this. Its loop handles `refusal` and `max_tokens` first. For any remaining `stop_reason` other than `tool_use`, usually `end_turn`, it keeps the reply only when `response.content` is non-empty:

```python
if response.stop_reason != "tool_use":
    if response.content:
        self.messages.append({"role": "assistant", "content": response.content})
    break
```

`self.messages` is the conversation sent with each `messages.create` call. The loop ends whether or not the reply was stored.